Some replies from a domain registrar's Claude API support chatbot are true but miss the point. A customer wants to move a domain away and gets renewal instructions. The developer needs to know whether the chatbot misread the request or read it correctly and answered poorly. Two task metrics separate these problems.

Query comprehension accuracy evaluates how accurately Claude interprets inquiries across topics. To measure it, review a sample of conversations and check whether Claude correctly read the customer's intent, the critical next steps and what a successful resolution looks like. Aim for 95 percent or higher.

Response relevance assesses how well the reply addresses the customer's specific question or issue. Rate each response in a set of conversations, and use LLM-based grading, where a language model does the rating, to cover volume. The target is 90 percent or above.